**Q: Which AWS regions belong to which geography for Claude's Messages API on Bedrock? I'm guessing Canada has its own.**

Canada has no geography of its own; `ca-central-1` falls under US. For the Messages API on Claude in Amazon Bedrock, the geographic endpoint types are inference profiles that route across several regions in one geography. They are offered here:

- **US:** `ca-central-1`, `us-east-1`, `us-east-2`, `us-west-1`, `us-west-2`
- **EU:** `eu-central-1`, `eu-central-2`, `eu-north-1`, `eu-south-1`, `eu-south-2`, `eu-west-1`, `eu-west-2`, `eu-west-3`
- **JP:** `ap-northeast-1`, `ap-northeast-3`
- **AU:** `ap-southeast-2`, `ap-southeast-4`

Every one of these regions also offers the global endpoint. The other Canadian region, `ca-west-1` (Calgary), is global only. Claude Managed Agents has a separate region list.